**`ANTHROPIC_AUTH_TOKEN`: filling it for a cURL call**

`ANTHROPIC_AUTH_TOKEN` supplies the access token for a cURL request that creates a Claude Managed Agents session (beta). Obtaining the token takes two steps. First, set up Workload Identity Federation with the default scope, `workspace:developer`. Second, exchange your workload's identity token for an access token. Limit the variable to the shell that runs the cURL request, since it takes precedence over your federation settings.